**We resell Claude API access. Does anything change when we create a customer's user profile for Linked billing?**

One field changes. An organization that resells API access also includes `access_type` with the value `passthrough` when it creates the user profile for the customer, that is, the profile that the customer's Claude organization gets linked to:

```json
"access_type": "passthrough"
```

Check this if you copied an example that has no `access_type`. Omitting the field creates a profile of type `application`, so a reseller needs to set `passthrough` explicitly at creation. Linked billing is part of the Claude Platform OAuth beta, so its endpoints and parameters can change during the beta.